A lab-inventory agent continued its cut-off answers without trouble until the developer made one tool definition strict. Since then, answers that stop in the middle of a text block come back with nothing to continue from.

The agent uses Resumable Messages on Claude Platform (beta, header `resumption-2026-10-08`), which continues a stopped turn with a resumption token. Four kinds of request can pause only directly after a server tool call or result:

- requests with a strict tool
- requests with an output format
- requests to a model that can't continue an incomplete block
- some requests with `stop_sequences`

The strict tool put the agent in the first group. It should check each `max_tokens`, `server_timeout` or `pause_turn` stop for a `resumption` field of type `unavailable` in `stop_details`, which marks a stop with no token, and handle that case separately.